**Q: We settle half our decisions in DMs and hallway chats. If we add an AI agent to the team, will it pick up on those?**

According to Anthropic, it won't. Lesson 1 of its June 24, 2026 article "Building effective human-agent teams" is to work in public and give agents broad context. The reason Anthropic gives is that agents build their understanding entirely from the text a team makes searchable, meaning Slack, code, docs and meeting notes. Private messages, hallway conversations and restricted documents can't supply context to an agent. The article states it this way: "For an agent, if it's not written down and accessible, it doesn't exist." A decision made in a DM or a hallway stays invisible to the agent until someone records it somewhere the agent can search.